**Design note: the tenant boundary in Claude's sensitivity label blocking**

Claude's label blocking, a beta for Enterprise plans, ties a list of Microsoft Purview sensitivity labels to a Microsoft Entra tenant. Each Claude organization connects one tenant, but several organizations can connect the same one. That arrangement determines who is affected by each change.

**Lists are combined in the connector.** Suppose Organizations A and B share a tenant. When A disconnects the tenant, all of A's labels stop being blocked. B's labels remain blocked in the Microsoft 365 connector.

**The approval is shared and outlasts a disconnect.** After A disconnects, the approval given to Claude still exists in Microsoft Entra as the enterprise app M365 Tenant Verification for Claude. Removing it takes the Cloud Application Administrator role or higher. The admin opens Entra ID > Enterprise apps, switches the application type filter to All applications, opens that app, and clicks "Delete" under Properties. B loses the approval too, as does any other Claude organization connected to the tenant.

**Accounts from elsewhere are unaffected.** If an employee shares a labeled file with a contractor who connects using another tenant's account or a personal Microsoft account, the labels aren't blocked for that contractor.

**Microsoft 365 permissions are a separate layer.** Blocking limits what Claude works with, while people can still open the same content in Microsoft 365. The check is purely a match between labels and the list. Data loss prevention policies in Purview aren't evaluated, and neither are policies written for Microsoft Copilot.